Which responses are safe to keep on disk? A developer at a bike-sharing service asks this after writing a log checker that saves everything it downloads, including small files that turn out to differ the next day.

The checker reads the transparency log for Access Transparency (beta) through the Claude Platform Compliance API. The log serves tiles, which are blocks of Merkle hashes, and entry bundles, which hold leaf bytes. Once a tile or bundle is full, it never changes, and its header reads:

```text
Cache-Control: private, max-age=604800, immutable
```

All other responses, including checkpoints, proofs, keys, partial tiles and errors, come with:

```text
Cache-Control: private, no-store
```

The checker's HTTP cache can therefore reuse full tiles and full entry bundles, and it should not store the rest. Both values include `private`, so the cache must belong to the requesting client and must not be shared.